**How a Code Change Reaches Production at Mid-Ohio Food Collective**

FreshTrak is the software platform that Mid-Ohio Food Collective builds for pantries and food banks. Anthropic's case study on the organization describes how its engineers move work to production with Claude. The steps below follow that account.

1. **Pick the tool for the job.** Engineers can brief Claude Tag in Slack, or they can use Claude Code for deeper work: larger refactors, migrations and multi-service changes. Much of the deeper work is modernization of a legacy codebase more than 15 years old. Mark Mollenkopf, Director of Software Engineering, said the team is updating it "with new levels of access, security, and an enhanced user interface."

2. **Let Claude Tag prepare the change.** Once briefed, Claude Tag works through the FreshTrak codebase and opens a pull request, which is a proposed set of code changes awaiting review. It then takes the team through rounds of review before anything reaches the CI/CD pipeline, the automated path that builds and deploys code.

3. **Check state rules against state guidance.** Every state that adopts FreshTrak has its own eligibility logic, reporting formats and consent language. When Claude implements such rules, the engineers and local program staff interpret each requirement, compare every implemented rule with the state's guidance, and sign off before it ships. The content expertise and the relationships with state agencies remain theirs.

4. **Clear three gates before merging.** A change needs a human engineer's approval, passing automated tests, and at least one round of Claude-assisted code review on the pull request. Nothing merges without all three.